**Do I have to copy the other side's draft out of Word and paste it into a chat window for Claude to review it?**

No. In Anthropic's Claude for legal teams offering, Claude works inside Word and Outlook, where legal teams already draft and negotiate. You can have Claude review counterparty paper, meaning the other side's draft, against your team's playbook, and its edits appear as tracked changes without you leaving the document. The related product, Claude for Microsoft 365, handles full redlining with tracked changes and document comparison in Word, and it drafts the next turn for your review.